It is late afternoon, and Greta wants to tighten how long Claude may keep running unattended on the department's busiest Linux server. Several colleagues closed their laptops hours ago with long jobs still going.

The setting she wants is the time limit for no connection in Claude Desktop SSH remote sessions, where a remote server on the host runs the Claude Code engines. It is set on Linux hosts and requires Claude Desktop 6.6395.0 or later on each connecting device. The change also reaches work already under way: when an administrator sets or lowers the limit, each remote server that has already had no connection for longer than the new limit stops within two minutes and ends its engines. Their running turns are lost. Greta should tell her users first and try the limit on a host where no one else has work running.